The pre-meeting skill of Claude for Financial Advisors has an instruction for recognizable or public-figure names. If such a name matches a record in a connected CRM, Claude is to treat it as a household like any other, and is told not to refuse, hedge or ask for extra justification because the name is well known. This is guidance for how Claude proceeds, not content for the document. The prep doc carries no note, disclaimer or aside about the name being recognizable.